**How the LLM judge in the Claude Cookbook RAG guide treats wording**

The LLM judge in the Claude Cookbook's Retrieval Augmented Generation guide (July 2, 2024), Claude 3.5 Sonnet in the recorded run, graded on substance and not on phrasing. It compared each generated answer with a reference answer. A generated answer could use other words, be shorter or go into more detail and still be marked correct, provided that it held all the critical information from the reference and did not contradict it. One recorded exception involved an added claim that the reference did not support.